`aws:PrincipalAccount` is the condition key that exempts Anthropic from a resource control policy (RCP) for Enterprise Frontier Safeguards customer-owned storage on Amazon S3 (beta). In the Deny statement that blocks outside principals, it goes beside `aws:PrincipalOrgID` under `StringNotEqualsIfExists`:

```json
{
  "Sid": "EnforceOrgIdentities",
  "Effect": "Deny",
  "Principal": "*",
  "Action": ["sts:*", "s3:*", "kms:*"],
  "Resource": "*",
  "Condition": {
    "StringNotEqualsIfExists": {
      "aws:PrincipalOrgID": "o-exampleorgid",
      "aws:PrincipalAccount": "804820989669"
    },
    "BoolIfExists": { "aws:PrincipalIsAWSService": "false" }
  }
}
```

Where the statement already lists accounts under that key, put `804820989669` in the existing list and don't add a second line.